**Q: I'm relocating soon and honestly don't know which bit of bureaucracy comes first once I arrive. Is there something in the Basic Docs plugin for Claude that lays it out?**

A: There is. The `basicdocs-moving` component of Basic Docs covers the first steps after moving to a country or a city, and it gives them in order. The Claude marketplace listing names four: registering an address, the tax number, health insurance and the residence permit. Each step is drawn from the agency's own page. The listing also says that Basic Docs is not legal advice and that it hands nothing in.